# Design note: operating the self-hosted Agent Proxy in Kubernetes

This note records four decisions for running the Claude Code self-hosted Agent Proxy, which runners and sessions use as an HTTPS proxy, in a pod.

**Image contents.** The image ships CA certificates, even if it is otherwise minimal. The proxy checks the Anthropic API and every host that sessions call against the trusted certificates of its machine. It respects `SSL_CERT_FILE` and `SSL_CERT_DIR` as well.

**Hosts with a private CA.** On an ordinary machine, the CA's certificate is added to the trust store and the proxy is restarted. For a pod, the trust store in question is the image's, so the private CA is added there.

**Changing settings.** Every setting is an environment variable, and a new value requires a restart. In Kubernetes the sequence is to edit the `env` field of the pod spec, roll out the changed spec, and wait for the rollout. Downtime matters: once the proxy has been unavailable for longer than a runner's lease, the runner can exit, and its sessions are interrupted. The VM procedure differs. There, an edit to the systemd service file itself needs `sudo systemctl daemon-reload` ahead of the restart.

**Egress credentials.** When the URL of a corporate egress proxy includes a password, the pod reads it from a Secret through `secretKeyRef`. The equivalent on a VM is an `EnvironmentFile=` readable by root alone.